A vendor sells a help desk assistant that customers deploy in their own clouds. Some reach Claude through AWS, some through Google Cloud, and some through Microsoft. The vendor's engineer wants one approach to logging requests and responses, and wonders whether she needs a separate home-made wrapper for each cloud.

Anthropic SDK middleware fits. It is a hook that runs your code before the HTTP client sends a request and after the HTTP client receives the response. Its status is stable on each of these platforms:

- Claude API
- Amazon Bedrock
- Amazon Bedrock (bedrock-runtime)
- Claude Platform on AWS
- Claude Models on Google Cloud (Anthropic managed)
- Claude Models on Google Cloud (Google managed)
- Microsoft Foundry

She can therefore plan her logging as middleware for all three customer groups: code that records the outgoing request, forwards it to the next handler, records the response, and returns it.